**I've shipped native SDK work before. My guess is that the docs for Zoom's Unreal wrapper aren't the final word on behavior and I should go back to the native references. Is that the recommended approach?**

That matches the advice. The Meeting SDK Unreal Guide in the partner-built Zoom plugin, found in Anthropic's knowledge-work-plugins GitHub repository, says to treat the Unreal wrapper docs as mapping docs. After reading them, it advises cross-checking behavior against the Zoom Meeting SDK Windows/native references for base semantics, meaning what a call fundamentally does. Start with the wrapper docs for the mapping into Unreal Engine, then verify the behavior in the Windows/native references.